**Any survey data on people lacking time between meetings? I recall Zoom sponsoring something.**

Zoom commissioned a survey from Morning Consult, which Anthropic's case study on Zoom cites to describe the time and productivity problems that followed the surge in remote work. In it, 82% of leaders and 72% of employees reported insufficient time between meetings or chats to complete tasks. The survey also found that 35% of leaders, over one-third, spent three or more hours daily on in-person meetings or email. That 35% figure covers leaders only, while the question about time between meetings has separate results for leaders and employees.